**Is a 400 on a fallback credit retry the end of the road for that user's request? Right now I'd just show an error screen.**

Usually not. Fallback credit, a Claude API beta enabled by the `fallback-credit-2026-07-01` header, bills a retry on another model at cache read prices when the retry sends the token from the refusal. Most retries redeem that token on the first try, so a 400 rejection is the uncommon case.

When one does occur, send a simpler retry, and if that one is rejected too, a simpler one still, so that the user ends up with an answer. One limit applies: server tools must not run twice. If they ran during the refused request, stop before the retry that carries no token and let the error reach your application.